Python's `json.loads()` converts serialized JSON text into ordinary values, and it is the function to apply to a serialized Claude tool input before inspecting it. Its JavaScript counterpart is `JSON.parse()`. Parsing matters on the Claude API because Unicode and forward-slash escaping differs between model versions. Once the text is parsed, code compares field values and the escaping no longer affects the outcome. Raw string matching on the serialized input should never be used.

```python
import json

serialized = r'{"route": "api\/orders"}'
tool_input = json.loads(serialized)

if tool_input["route"] == "api/orders":
    print("orders route requested")
```